Playbill blurbs for a regional theatre are drafted by a small C# tool, and its author fears a rewrite now that she needs a Claude capability still gated behind an `anthropic-beta` header. Little changes. With the Anthropic C# SDK, a beta request keeps the overall shape of a regular one: a `MessageCreateParams` with `Model`, `MaxTokens` and `Messages`.

Inside that object, two things differ. A `Betas` list carries the feature's flag string, and the user turn is a `BetaUserMessageParam` where the regular request has `UserMessageParam`.

```csharp
using System;
using Anthropic;
using Anthropic.Models.Beta.Messages;

AnthropicClient client = new();

var response = await client.Beta.Messages.Create(new MessageCreateParams
{
    Model = "claude-opus-5-6",
    MaxTokens = 4096,
    Betas = ["<beta-flag>"],
    Messages = [ new BetaUserMessageParam { Content = "Write a blurb for our autumn comedy." } ],
});

Console.WriteLine(response);
```

She replaces `<beta-flag>` with the real flag, and uses the beta namespace and `client.Beta.Messages` path shown here.